A hotel group plans to let each property reword its concierge bot's instructions at any time, including during open guest chats. The bot runs on Claude Fable 5.1, and the developer wants to provoke the problem in a sandbox first.

Changing instructions makes earlier thinking blocks fail the prefix check, the Claude API's comparison of `system`, `tools` and prior messages against what a block's signature recorded. On Claude Fable 5.1, Opus 5.5, Sonnet 5.5 and Haiku 5.5, the result might be a 400 error or no error. This test reveals which:

1. Take a conversation holding a thinking block from Claude Fable 5.1, and change or add the `system` prompt.
2. Send it to the same model with the beta header `thinking-binding-controls-2026-08-01`, leaving `prefix_mismatch_behavior` unset.

The response shows the case for that one request only, so the bot's code should handle both.